**If we upgrade a Claude project to the new version, do we lose its cost code tags?**

Upgrading a project to the new version of projects (beta) copies its project tags, the Claude Enterprise beta feature that labels a project with codes like `cost_code` for spend reporting. There is one exception tied to timing: projects upgraded on or before November 30, 2026 may need their tags added again.

For a project upgraded by that date, check its tags after the upgrade. If they're missing, the project's creator has to add them, since only the creator can tag a project on the new version and the Admin API can't do it yet. New tags take about two hours to show up, and usage during that window may stay untagged.